The loopback mode of Anthropic Sandbox Runtime (srt) on Windows (alpha), which decides whether sandboxed commands can reach `localhost` services, is set at install time and applies to the whole machine. Its filters need an administrator, so the mode changes only by running `windows-install` again, elevated, with `--force`, the flag required for any other change to an existing install. Passing `--allow-loopback` on that run opens loopback, and leaving it out closes loopback again.